**Architecture decision record: keep both OAuth metadata documents unchanged**

*Status:* accepted.

*Problem.* Members use an internal analytics MCP server from Claude Enterprise through an MCP tunnel, and its authorization server is private. After routing that server through the tunnel, Claude has to learn the endpoint URLs by one of two methods.

*Option A, split metadata.* We edit the authorization server's metadata and the MCP server's protected-resource document so that they list a hostname for browsers and a tunnel hostname for Claude. Each application that validates the `issuer` sees a new value, and connected members might have to connect again. This method is meant for cases where none of the conditions under option B holds.

*Option B, Tunnel OAuth configuration.* A connector setting holds the URLs and the documents stay untouched. It is the right method when any of these is true:

- Clients on our own network read either document to sign in.
- We can't edit both documents.
- We prefer to keep tunnel hostnames out of them.
- The authorization server adds its own issuer to the redirect after sign-in, as Keycloak does.

*Decision.* Option B. An in-house command-line tool reads the metadata to sign in, which meets the first condition.

*Client.* This setting accepts dynamic client registration or our own OAuth client, and the form picks **Your own OAuth client** when the Owner enables it. Our authorization server supports neither dynamic registration nor Claude's OAuth client, which depends on a Client ID Metadata Document, so we register a client with the callback URL `https://claude.ai/api/mcp/auth_callback` and record its client ID.

*Consequences.* The Owner adds a new connector, and everyone who was connected has to connect again.